**Is there a way to list our organization's effective spend limits from Rust? I went looking for a `SpendLimit` result and I'm not sure what type to expect.**

Yes. The Anthropic Rust SDK exposes effective spend limits through `client.organization().spend_limits().effective()`. Its one method is `list`, which takes an `EffectiveListParams` value and calls `GET /v1/organizations/spend_limits/effective`. The items are typed `SpendSummary`, so awaiting the call gives you a `Page<SpendSummary>`.

```rust
// params: EffectiveListParams
// returns Page<SpendSummary>
client
    .organization()
    .spend_limits()
    .effective()
    .list(params)
    .await
```

The `effective()` resource has no `retrieve` or `update` method. Requests to raise a spend limit are handled by a sibling resource, `client.organization().spend_limits().increase_requests()`.